Lena, a student learning to write Claude Code plugins, studies the built-in agents-md mod as an example and wants a list of everything it asks of the engine. Hooks in a mod are functions `($, e, next)`, and agents-md calls seven things on `$`: `fs.ancestors`, `session.root`, `session.cwd`, `env.get`, `ui.log`, `telemetry.log` and `telemetry.mark`.

Two of them have details she should note. `fs.ancestors`, the walk that finds `AGENTS.md` files, finds nothing on a thin client, whose workspace files are remote; the engine's own walk behaves the same way. `env.get` reads `HOME` and `USERPROFILE` once per load, the profile first on a Windows spelling of the working directory, so that a `~/` path the model hands a Read resolves where the Read tool reads it. It also reads `CLAUDE_CODE_SIMPLE` and `CLAUDE_CODE_DISABLE_ATTACHMENTS` on every Read.